**Q: I have a working curl script that updates my managed agent with `Authorization: Bearer $ANTHROPIC_API_KEY`. To move it to Claude Platform on AWS, do I just swap the hostname and keep that line?**

Swapping the host isn't the whole change. The bearer header with an Anthropic API key belongs to the direct `api.anthropic.com` form of Update Agent (Claude Managed Agents, beta). The Claude Platform on AWS form drops it and authenticates with AWS credentials and Signature Version 4 (SigV4) signing. In place of the `Authorization` line, it has:

```bash
--aws-sigv4 "aws:amz:$AWS_REGION:aws-external-anthropic" \
--user "$AWS_ACCESS_KEY_ID:$AWS_SECRET_ACCESS_KEY" \
-H "x-amz-security-token: $AWS_SESSION_TOKEN"
```

It also adds `-H "anthropic-workspace-id: $ANTHROPIC_AWS_WORKSPACE_ID"` and points at `https://aws-external-anthropic.$AWS_REGION.api.aws/v1/agents/$AGENT_ID`. Your JSON body and the version and beta headers can stay as they are.